**Glossary for operating self-hosted Managed Agents workers**

These terms apply to self-hosted environments in Claude Managed Agents, which is in beta under the header `managed-agents-2026-04-01`.

**Worker helpers.** The code that runs the claim and keep-alive loop for a worker. You don't call those endpoints directly.

**Operations tooling.** Your own monitoring or administration code. It reads the queue with `GET /v1/environments/{environment_id}/work/stats` and ends a session with `POST /v1/environments/{environment_id}/work/{work_id}/stop`.

**Acknowledgment.** The step the helpers perform on each claimed item before processing it. Claimed items still lacking it are counted in `pending` (`Pending` in C# and Go), which is near zero when all is well. A lasting non-zero count reveals a worker stalled between claim and acknowledgment, so alert on that.

**Lease heartbeat.** The point at which a worker detects a stop request, whichever mode was used.

**`stopping`.** The state a work item enters after a default stop request. It lasts until the worker has detected the request, canceled the session's in-flight tool calls and confirmed the shutdown. The state then becomes `stopped`.

**Forced stop.** A request with `force: true`, which records `stopped` without waiting for confirmation. An in-flight tool call is not cut short any sooner.

**Synchronous custom tool.** A tool defined with `@beta_tool`. A Python SDK worker cannot cancel one. On a stop, the worker allows up to 150 seconds in total for such calls, then posts an error result for any unfinished call while the tool itself keeps running.

**Session.** A stateful resource whose transcript persists until you delete it.

**ZDR.** Zero data retention. Managed Agents is not eligible, with one exception: self-hosted Managed Agents under Legacy ZDR.